**Measuring a member's daily claude.ai use**

How many messages did a member send in claude.ai on a particular day, and how many used extended thinking? A Claude Enterprise organization finds the answers in `message_count` and `thinking_message_count`. The number of MCP connector invocations appears as `connectors_used_count`, and the number of times the member opened a shared conversation in a project appears as `shared_conversations_viewed_count`. All four sit inside the `chat_metrics` object (`AnalyticsChatMetrics`), which covers a single user for a single day and is returned by `GET /v1/organizations/analytics/users` to keys holding the `read:analytics` scope.